Responsiveness suffers when an agent sits idle behind a slow data export or a long test run. The Claude Managed Agents beta lets the agent keep working and keep answering messages during calls like these. The client's part is to respond to every tool call as its event comes in. To get this behavior, known as async tools, include `async_tools` in the request that creates the session.